**Starting a workflow from a label**

Adding the label "action-required" to a message can star it and alert the user with `priority: "high"` in the email-agent demo (`anthropics/claude-agent-sdk-demos`). Both actions come from `ListenerContext`, the second argument of a listener's TypeScript handler, while the first argument carries the email and the label. The demo implements this as an `email_labeled` listener called "Workflow Automation Router", with the id `workflow_router`.

```typescript
export async function handler(
  data: { email: Email, label: string },
  context: ListenerContext
): Promise<void> {
  // Trigger different workflows based on labels
  if (data.label === "action-required") {
    await context.starEmail(data.email.messageId);
    await context.notify(`Action needed: ${data.email.subject}`, {
      priority: "high"
    });
  }
}
```